A company's jurisdictional footprint, hiring review triggers, restrictive covenant policy and offer letter template location all come from one configuration file, `~/.claude/plugins/config/claude-for-legal/employment-legal/CLAUDE.md`. The same file holds, under `## Outputs`, a work-product header that varies with the user's role, which is described under `## Who's using this`. Loading that context and placing the header at the top of the output are instructions given to Claude by the `hiring-review` skill, part of the employment-legal plugin in Anthropic's claude-for-legal GitHub repository.